A connection to app.hermoso.ai, a component for website analytics called `site-analytics`, one for analyzing campaign results called `campaign-analyst` and one for reporting across ad accounts called `ads-report` are packaged together in a single Claude marketplace plugin. Hermoso AI makes that plugin, and both the plugin and its connection are named Hermoso Ads Reporting.